**Does the audit collector in openshell-policy just throw away the requests that were blocked?**

It keeps them. In the openshell-policy reference in anthropics/claude-quickstarts, `agentpolicy collect-audit` is the audit collector, running on the sandbox host and following the stream of every worker sandbox. It treats the two kinds of network decision differently. Allowed decisions are kept as evidence of use, but only those that the sandbox's own policy explains. Denied decisions are kept too, apart from that evidence, as a record. Because the collector reads the OpenShell gateway's stream from outside the sandbox and drops lines the policy does not explain, it limits an agent's ability to forge evidence of use, though real use of a rule the agent holds still counts.